After a consulting project ended, Aisha archived the container holding her agent's notes. Now a colleague asks her to look up one note, correct another and clear out a few obsolete ones.

The container is a Claude API memory store (beta), and archiving restricts it permanently, because the step can't be undone. An archived store can't be attached to new sessions. Its memories can't be created or updated, and the store itself can't be updated.

Several actions remain available. Aisha can still read the store's memories, delete them, redact their versions and delete the store. So the lookup and the cleanup are both possible, while the correction isn't, since that would update a memory in an archived store.